`time.sleep(300)` followed by a single status check worked when a gardening-advice app fed three conversations into its memory reorganization. With sixty conversations, five minutes pass and the job is still going.

No fixed wait fits a dream, the asynchronous Claude Managed Agents job that produces a new memory store from an existing one plus past session transcripts. Dreams, in research preview on the Claude API, typically take minutes to a few hours, and the number of input transcripts drives the duration. Poll by ID instead. In the Python SDK:

```python
while dream.status in ("pending", "running"):
    time.sleep(10)
    dream = client.beta.dreams.retrieve(dream.id)
```

Each pass waits ten seconds and replaces `dream` with the freshly retrieved resource. The loop exits on `completed`, `failed` or `canceled`, so check `dream.status` afterward before using the output. The SDK supplies the `dreaming-2026-04-21` beta header.